**Q: What goes at the top of the `SKILL.md` for the code-standards skill in plugin-dev's `code-quality` example?**

It opens with YAML frontmatter, the metadata block between two `---` lines, and that block has three fields: `name`, `description` and `version`. In `skills/code-standards/SKILL.md` of the sample `code-quality` plugin, from the plugin-dev plugin in anthropics/claude-plugins-official, it reads:

```markdown
---
name: Code Standards
description: This skill should be used when reviewing code, enforcing style guidelines, checking naming conventions, or ensuring code quality standards. Provides project-specific coding standards and best practices.
version: 1.0.0
---
```

The name is `Code Standards` and the version is `1.0.0`. The description begins by listing the situations the skill is meant for: "This skill should be used when reviewing code, enforcing style guidelines, checking naming conventions, or ensuring code quality standards."